What drives a scientist, how they define success, whose approval matters and how the framework fits are recorded together as value system alignment. Beside that record go the mismatches to avoid, each described by a scenario and a prevention, and a plan for communicating in talks, papers and grants and with mentors. All three appear on the second page of the Impact Assessment Document, the deliverable that the Optimization Function Selection skill in Anthropic's bio-research plugin asks Claude to write.